# Troubleshooting: 400 errors and unblocked requests under HIPAA readiness on the Claude API

HIPAA readiness is one of Anthropic's data handling arrangements for the Claude API, separate from zero data retention (ZDR, which comes as Legacy ZDR and the beta EFS ZDR, the latter rated for `api.anthropic.com` only). Some Messages API features qualify for ZDR but not for HIPAA readiness, and the API doesn't respond to all of them the same way.

## Symptom: a thinking request returns a 400 error

Check whether the request sends the `thinking-display-titles-2026-12-01` beta header. A HIPAA-enabled organization that sends this header gets a 400 error, because thinking titles (`display: "titles"`) are ZDR eligible but not HIPAA eligible. Remove the header and the titles setting. Thinking itself (the `thinking` parameter) and adaptive thinking are eligible under both arrangements.

## Symptom: a browser use request goes through

This is expected. The browser use tool (`browser` toolset) isn't covered under HIPAA readiness, yet requests that include it are not blocked. It is a client-side tool and is ZDR eligible. The computer use tool (`computer` toolset or tool) has a different rating: it is eligible for both, with screenshots and files captured and stored in your environment.

## Symptom: a feature stores nothing but is rated "No" for HIPAA

ZDR eligibility and HIPAA eligibility are rated independently. The advisor tool (`advisor`) stores nothing server-side after the response. The tool search tool (`tool_search`) searches tool definitions in memory per call. Threshold compaction (`context_management`) round-trips its results statelessly through the response. All three are ZDR eligible, and none is HIPAA eligible.

Before sending protected health information through a feature, check Anthropic's HIPAA Implementation Guide for what your BAA covers.